A rule at a toy company stops the "Prototype Lab" team from sharing unreleased sketches' descriptions with Claude. After a reorganization, the team is retitled "Concept Lab", and the rule goes quiet with no error.

The rule runs on an AI security server for Inference hooks, the Claude Enterprise feature that asks the organization's server to allow or deny governed requests. It reads `actor.groups`, which lists the user's groups by `name`, whether they were created in claude.ai or provisioned by the company's identity provider. A name can change, and a rule that matches a name stops applying to a group that is renamed.

The opposite surprise is possible too: two groups can have the same name, and a name-matching rule applies to every group with that name. The developer updates the rule and adds a rule review to the renaming checklist.